**How long an uncleanly stopped server blocks an upgrade**

Twenty seconds is how long self-hosted Claude Managed Agents keeps counting a server as running after a shutdown that wasn't clean. That count matters to an upgrade, whose database migration is refused while servers from a different release are considered active. Nothing in the database changes when this happens. To recover, redo the upgrade beginning at "Stop running work", check that every server has stopped, and sit out the 20 seconds if any of them exited uncleanly. The log reports this refusal as `servers of another release are still running`.